`init` and `renew-cert` are the two documented subcommands of `setup`, the setup component for MCP tunnels on Claude Platform (research preview). The first attaches to a tunnel, or creates one, and then provisions a certificate authority (CA), a server certificate and the tunnel token. The second has a narrower job and only issues a new server certificate. Under Docker Compose, either name fills the same slot:

```bash
docker compose run --rm setup <subcommand>
```